Nothing in the code of a farmers' market stall-description generator mentions a key, yet it works on its author's laptop. Inside a fresh container, the same C# program fails with a 401 error from the Claude API.

```csharp
using Anthropic;

AnthropicClient client = new();
```

Both results match how the Anthropic C# SDK handles credentials. The client needs a credential to call the API, and the API answers 401 when there is none. `ApiKey` and `AuthToken` may stay unset, though, because the client can find a credential from a CLI sign-in or from Workload Identity Federation. The author had signed in with the CLI on the laptop, and the container has no such source.

The container needs a credential of its own: federation, a Developer API key in `ANTHROPIC_API_KEY` (or `ApiKey`), or an access token in `ANTHROPIC_AUTH_TOKEN` (or `AuthToken`).